# Design note: what an authorization server sees from plugin connectors in Claude Desktop on 3P

**Background.** In Claude Desktop on 3P, the remote MCP servers that a plugin lists in its `.mcp.json` appear as connectors. Claude can call them in the tasks, chats, and Code sessions that load the plugin, whether it came from one of the organization's marketplaces or a user added it. This note follows a sign-in made outside **Code** from creation to removal, for the team that runs the OAuth authorization server.

**Client name.** An authorization server that restricts client names must allow the pattern `Claude Code (plugin:<plugin-name>:<server-name>)`. The plugin name comes from `plugin.json` and the server name from `.mcp.json`. A plugin named `support` with a server named `tickets` therefore needs `Claude Code (plugin:support:tickets)`.

**Registration volume.** Each user's first sign-in on a device registers a client. Signing in again after **Disconnect** registers one as well. Compare the expected count with any limit on registrations, for example an hourly limit per network address.

**Storage.** On Windows and Linux, Claude Desktop keeps sign-ins to plugin servers in a file that is not encrypted.

**Ending a sign-in.** The user goes to **Plugins**, opens the server's page, and clicks **Disconnect**. Claude Desktop removes the sign-in from the device. It also revokes the sign-in at the authorization server, but only if that server supports revocation. Without that support, the local removal is all that **Disconnect** does.